**Public client flows and brokered sign-in failures**

Token requests that Claude Desktop on 3P makes through the OS identity broker carry no client secret, so the Microsoft Entra app registration needs **Allow public client flows** set to **Yes** under **Authentication**. If the setting is left at No, the brokered sign-in fails, and changing it to **Yes** is the remedy. The error shown in that case is `AADSTS7000218`.